Every web lookup by the parts-finder helper in a vintage-motorcycle restoration app comes back with `url_not_allowed`, although the tool is clearly available to it. The lead agent is limited to two service-manual sites, while the helper is limited to three parts retailers.

The two lists share no domain, and that explains the failure. In a Claude Managed Agents multiagent session (beta), a roster agent (one the coordinator can spawn) is bound by its own `allowed_domains` and also by the coordinator's current list, and allow-lists intersect. With disjoint lists, `web_search` / `web_fetch` stays present, but each call fails with `url_not_allowed`.

The repair is to keep the roster agent's allow-list inside the coordinator's. Adding the three retailers to the coordinator's `allowed_domains` makes the helper's list a subset. The developer should also confirm that no `blocked_domains` list names them, since block-lists combine as a union.